Developers who need a server to sign Zoom Cobrowse SDK tokens can start from an official sample. After cloning it and running `npm install`, they create a `.env` file with three variables, using port 4000 in the example from the Zoom plugin's cobrowse guide:

```
ZOOM_SDK_KEY=your_sdk_key_here
ZOOM_SDK_SECRET=your_sdk_secret_here
PORT=4000
```

Running `npm start` then launches the server. The repository to clone is Zoom's `cobrowsesdk-auth-endpoint-sample`, at `https://github.com/zoom/cobrowsesdk-auth-endpoint-sample.git`.